The protocol template that a company gives Claude for clinical trial protocol drafting should be added as a Markdown (.md) file. It is part of the required context, next to the internal documents, prior clinical data and preclinical data on the drug. After the user confirms the endpoint and sample size assumptions, Claude can draft the protocol using that template.